An analyst at an investment firm keeps getting search results that are too old or come from sites she does not care about. She wants recent financial material from chosen websites, and she would like a quick lookup on some days and a deeper one on others.

The Tavily plugin for Claude Code lists features for each of these wishes. Domain filtering narrows a search by website, and time-range filtering narrows it by period. The plugin offers multiple search depths, ranging from ultra-fast to advanced. It also supports topic-specialized queries in three categories: general, news and finance. Her market questions fit the finance topic, while a colleague following headlines could use the news topic. The search skill can be invoked directly with `/tavily-search`.